# Review comments on a proposal for Claude Code scheduled tasks

**Proposal under review.** A team plans to automate several jobs with Claude Code cloud scheduled tasks (research preview), which are saved prompt, repository, and connector configurations started by triggers. The draft lists three copies of a PR review task (nightly, deploy script, new PRs), a placeholder weekly schedule on every task, an SDK port, and a post-deploy check.

**Comment 1: merge the three review tasks.** One task can hold one or more triggers and combine them. A single PR review task can run nightly, be triggered from a deploy script, and react to new PRs as well.

**Comment 2: set the event for new PRs.** Use a GitHub trigger on `pull_request.opened`. The task applies the team's own review checklist, leaves inline comments on security, performance, and style issues, and adds a summary comment. Human reviewers can then concentrate on design.

**Comment 3: remove the placeholder schedules.** No schedule is required. A task whose only trigger is GitHub runs when a matching repository event occurs, and a task whose only trigger is API runs when its endpoint is called.

**Comment 4: filter the SDK port.** The draft uses a GitHub trigger on `pull_request.closed`, which is the right event, but it should be filtered to merged PRs in the one SDK repository. The task then ports each change to the parallel SDK in the other language and opens a matching PR.

**Comment 5: start the post-deploy check from the pipeline.** Have the CD pipeline call the task's API endpoint after each production deploy. The task runs smoke checks against the new build, scans error logs for regressions, and posts a go or no-go to the release channel before the deploy window closes.